Anthropic's 2025 Economic Index tracked directive conversations, meaning those in which users delegate complete tasks. Over eight months their share rose from 27% to 39%, the first time automation usage exceeded augmentation. The 2026 State of AI Agents Report does not settle whether improving model capabilities or users learning to trust delegation drove the shift, but it says the direction is clear: enterprises are moving toward full task handoff.